**Our LLM gateway rejects the Auto mode review requests, so I told everyone to just start new sessions in Manual. Manual never asks for the review, right?**

That isn't always true. Starting new sessions in **Manual** mode is a valid way to stop these failures in Claude Desktop on third-party (3P), but it has gaps.

In the Claude tab on Claude Desktop 19.28495.1 or later, **Manual** mode also asks for the provider's Auto mode review, so it may not help there. After the built-in safety check ends, new **Manual** sessions request the review too whenever Claude can act in a browser or the preview pane.

To stop the failures even after that check ends, turn off both **Allow Auto mode** (`autoModeEnabled`) and **Server-side Auto mode checks**, and have users quit and reopen the app.